# Before and after: moving a fallback notice out of `system` (Python, Claude API)

A tutoring app runs on Claude Fable 5.1 with preserved thinking, so earlier `thinking` blocks are replayed and prefix-checked: the API verifies that the conversation before each block is unchanged. The app sometimes falls back to an older Claude model that accepts mid-conversation `role: "system"` messages.

**Before**

```python
if used_fallback:
    system = base_prompt + "\nA fallback model answered earlier. Keep replies short."
```

Once `used_fallback` is true, the extra line stays. Fable 5.1 then receives new prompt text together with blocks minted under the old text, and its first turn back reports `system_rerendered`. The break is easy to miss because the older model's turn in between reports only that unreadable blocks were dropped.

**After**

```python
system = base_prompt  # never changes

history.append({
    "role": "system",
    "content": "These instructions replace the previous model's: keep replies short.",
})
```

The appended message leaves earlier content untouched. The same form carries per-model instructions, which should say that they replace the last model's, and anything else that must change mid-conversation. One exception applies: when a route switches inside a tool loop, Claude Sonnet 5.5 can ignore such messages, so each model's instructions go in the shared `system` under a label.

**What the refactor leaves alone**

- `messages` keeps all thinking blocks for both models, because the API omits the ones the current model cannot read.
- The `block_binding` field and its beta header remain in the request across the switch. Acceptance depends on the request's `thinking` type, and on every model that runs the check the type that allows it is `adaptive`.